**Per-message effort persists across turns**

Per-message effort, despite its name, is not confined to a single response. In this Claude API beta (select models), a `system` message with `output_config.effort` sets a level that starts at a `user` turn with new input and then applies to the turns that follow. It ends only when a later message changes it. A conversation switched to `low` once therefore stays at `low` without a fresh effort message on every turn.